**How do I pass my OpenTelemetry trace ID along with an MCP tool call? Custom header, or inside the arguments?**

In the Model Context Protocol specification (2026-07-28), trace context travels in `params._meta`, the request's metadata object, beside the protocol fields. The key `traceparent` is reserved for OpenTelemetry, needs no prefix, and must follow the W3C Trace Context format. Here is a non-normative `tools/call` example:

```json
{
  "jsonrpc": "2.0",
  "id": 2,
  "method": "tools/call",
  "params": {
    "name": "get_weather",
    "arguments": {
      "location": "New York"
    },
    "_meta": {
      "io.modelcontextprotocol/protocolVersion": "2026-07-28",
      "io.modelcontextprotocol/clientInfo": {
        "name": "ExampleClient",
        "version": "1.0.0"
      },
      "io.modelcontextprotocol/clientCapabilities": {},
      "traceparent": "00-0af7651916cd43dd8448eb211c80319c-00f067aa0ba902b7-01"
    }
  }
}
```

The tool's `arguments` hold only `location`. `protocolVersion` and `clientCapabilities` remain required on every request.